While estimating costs for a phone plan comparison site, a developer multiplies one average reasoning length by the daily request count. Real traffic doesn't match: "Does this carrier sell prepaid plans?" uses almost nothing, and "Which of these two family plans is cheaper for us?" uses far more.

The spread is how adaptive thinking works on the Claude API with models such as `claude-opus-5-6`. Claude weighs two things per request: how complex the input is, and whether reasoning would improve the answer. A factual question may get no thinking block, while a multistep problem gets a long one. In one test at the default effort, a capital-city question took 0–6 thinking tokens and a pricing problem with two options took 90–163.

Those figures come from a single test. For the site's own numbers, the developer can track `thinking_tokens`, found under `output_tokens_details` in the response's `usage`, across real traffic.